The enrollment link for a Claude Platform user profile opens Anthropic's Verification Portal, where an end customer links that profile to their own Anthropic organization. Two rules decide who should get it. First, anyone holding the link can use it until it expires, so it goes only to the end customer it was created for. Second, the portal accepts the linking step only from an admin or owner of the customer's Anthropic organization, so address the link to a person in one of those roles.